**Limiting what an agent can do with a key or a mounted repository**

For as long as a Claude Managed Agents (beta) session lasts, sandbox code can use a mounted repository's token to fetch and to push. An agent that never has to push should have no write access, and the suitable credential is a fine-grained GitHub token carrying the minimum permissions. Keys held in a vault, the Managed Agents store for secrets, work similarly. Every action the key permits is open to the agent, so narrow the key's permissions at the issuing service.